A Python developer at a bike-rental company has decided to write her own code for connecting Claude to a browser that updates listings on partner sites. She would like a working reference to read first, and she is tempted to deploy whatever she finds.

Anthropic publishes an example browser driver for reading. It lives in the `browser-toolset` directory of the `anthropics/claude-quickstarts` repository on GitHub, at `https://github.com/anthropics/claude-quickstarts/tree/main/browser-toolset`. The example is a minimal driver, in both Python and TypeScript, for the SDK's browser toolset, the beta class that works with the browser use tool (`browser_toolset_20260801`). It drives Chromium by way of the Chrome DevTools Protocol. The example isn't production code, so she should study how it connects the toolset to a browser and then build her own driver for deployment, or start from a partner's driver.